**Exporting telemetry from a TypeScript agent while keeping its environment**

A TypeScript agent built on the Claude Agent SDK must keep `PATH` and `ANTHROPIC_API_KEY` while gaining OpenTelemetry settings. Passing only the telemetry variables would drop them, because the supplied object becomes the whole environment of the Claude Code CLI. Combine both sets, `process.env` first, and pass the result as `options.env` to `query`. Traces, a beta signal, need the extra flag shown.

```typescript
import { query } from "@anthropic-ai/claude-agent-sdk";

const otelEnv = {
  CLAUDE_CODE_ENABLE_TELEMETRY: "1",
  CLAUDE_CODE_ENHANCED_TELEMETRY_BETA: "1", // traces only
  OTEL_METRICS_EXPORTER: "otlp",
  OTEL_LOGS_EXPORTER: "otlp",
  OTEL_TRACES_EXPORTER: "otlp",
  OTEL_EXPORTER_OTLP_PROTOCOL: "http/protobuf",
  OTEL_EXPORTER_OTLP_ENDPOINT: "https://collector.example.com:4318",
  OTEL_EXPORTER_OTLP_HEADERS: "Authorization=Bearer your-token",
};

for await (const message of query({
  prompt: "List the files in this directory",
  options: { env: { ...process.env, ...otelEnv } },
})) {
  console.log(message);
}
```